A bootcamp instructor needs a simple way to explain to students why their coding tool has two separate dials that both seem to make answers better.

Lydia Hallie, of the Claude Code team, supplies an analogy in her July 7, 2026 article. Among Claude models, Fable is a specialist who has seen problems almost no one else has, Opus is the expert, and Sonnet is a really good generalist. The second dial, the effort level, decides how much time any of them spends on the task.

Hallie stresses that none of these is universally better. In her words, "The model setting is roughly how capable; the effort setting is roughly how thorough." She adds that most real tasks need some of both. The instructor can present the choice as two questions: who to bring in, and how long to let them work.